When the facts of a possible infringement cross borders, Claude's instruction is to flag that foreign-law analysis is required. Defenses specific to a jurisdiction outside the triage's jurisdiction scope are left unevaluated. Both points come from `/infringement-triage`, the skill in the ip-legal (IP Counsel) plugin of Anthropic's claude-for-legal repository that produces a flag list of infringement factors instead of a finding.